Sign-in scopes (`openid`, `email`, `profile`, `offline_access`), requested alone and without `connection_type`, make a Claude authorization request that needs no organization. The approval page for signing in with Claude (beta) therefore shows no organization choice. Every other request, Linked billing included, requires one of the person's Claude organizations. Even so, the app's **Who can link** setting can restrict sign-in to members of the developer's organization.